Watching raw cURL output from a streaming Claude Messages API call means reading pairs of lines, one beginning with `event:` and the next with `data:`. These pairs are Server-Sent Events (SSE), and the JSON on the second line has a `type` equal to the name on the first. In Anthropic's example the message opens with `message_start`, a block then runs through `content_block_start`, `content_block_delta` and `content_block_stop`, and the message ends with `message_delta` followed by `message_stop`, for six types in total.

```
event: message_stop
data: {"type":"message_stop"}
```